# Code review: a Python handler for `AskUserQuestion`

The change under review answers Claude's clarifying questions in the Python Claude Agent SDK. Those questions reach the `can_use_tool(tool_name, input_data, context)` callback as calls to the `AskUserQuestion` tool. The app adds an "Other" choice with a text box, and `custom_text` holds what the user typed there.

```python
return PermissionResultAllow(
    updated_input={
        "answers": {"Format": "Other"},
        "response": custom_text,
    }
)
```

**Comment 1: `questions` is missing.** The updated input has to carry the original questions array back, since tool processing depends on it. Pass it through with `input_data.get("questions", [])`.

**Comment 2: the key is wrong.** `"Format"` is the short `header`. Keys in `answers` are the full `question` text, and for a normal selection the value is the chosen option's `label`.

**Comment 3: "Other" is not an answer.** Offering an extra free-text choice is a good idea, because the generated options cannot anticipate everything. The value, though, must be the user's own words.

**Comment 4: drop `response`.** The typed text answers one specific question, so it belongs in `answers`. Setting `response` makes Claude receive "The user responded: …" in place of the per-question list, which would hide any other selections.

Suggested revision:

```python
from claude_agent_sdk.types import PermissionResultAllow

return PermissionResultAllow(
    updated_input={
        "questions": input_data.get("questions", []),
        "answers": {"How should I format the output?": custom_text},
    }
)
```

For tools other than `AskUserQuestion` that the app wants to approve without modification, the callback returns `PermissionResultAllow(updated_input=input_data)`.